# Porting note: supplying URLs after a move from the Messages API

An application that used web fetch on the Messages API already lives with a URL rule. Claude Managed Agents (beta, header `managed-agents-2026-04-01`) has a similar rule, but the two lists of accepted sources differ, so check every path by which your application hands links to the agent.

In Managed Agents, `web_fetch` opens a URL only if it has already appeared in the session. Sort your existing paths as follows.

**Paths that work**
- The text of a user message, including end-user text that you relay.
- The description of a `user.define_outcome` event.
- The address of a web search result.
- A full URL shown in the text of a page that `web_fetch` returned earlier, unless that page was a PDF.
- The result text of a custom tool that Claude called directly, unless the result is marked `is_error: true`.

**Paths to reroute**
- The system prompt and the agent's configuration, including `allowed_domains` entries.
- Files attached to a user message.
- MCP tool results, output from `bash` and the other sandbox tools, and Claude's own output.

The fix for a URL on a rejected path is to send it in a user message. The scheme is optional: `example.com/docs` can count without `https://`. A link that displays words in place of its address, such as "Contact support," cannot always be opened, so write out any address that the agent must reach.

Set `allowed_domains` on `web_fetch` as part of the port. The appearance rule reduces the chance that injected text builds a URL that carries private data, yet relayed text, search results, fetched pages and custom tool results remain able to add URLs to the session.